Spacing out API calls with `Sleep(200)` is the remedy when the Zoom Video SDK for Windows returns error 8, whose name is Call_Too_Frequently. A return value of 10 calls for a look at the SDK version, because it stands for Dont_Support_Feature. Code 9 marks a feature with no implementation and is named No_Impl. For 100, labelled Unknown, the logs are the place to investigate. Each of these values belongs to `ZoomVideoSDKErrors`, as described in the Windows troubleshooting guide of the Zoom plugin for Claude.